A developer at a pet supply store is designing a reorder flow: a customer asks the hosted assistant for the dog food from an earlier purchase. She knows that the server gates additions to the cart, and she needs to know which lookups satisfy that gate.

The storefront-mcp-server in anthropics/commerce-agents, the MCP server behind a hosted shopping agent on Managed Agents, keeps one provenance record per connection, and `add_to_cart` is provenance-gated. Two read tools record provenance: `search_products` and `get_product_details`. A third read tool, `get_orders`, contributes as well, because the order items that it returns count as provenance.

For her flow, the dog food counts as provenance once `get_orders` has returned it as an order item on that connection, just as a product found through search would. The cap on `add_to_cart` still applies.